Anthropic's workshop "Cyber at the Frontier, Level 1: Defend at the Speed of AI" is introduced with two claims about the threat to defenders. The first is that attackers now run AI agents. The second, in Anthropic's words, is that "The time from a public patch to a working attack has dropped from weeks to hours." The workshop's stated aim is to teach defenders to work at the same speed.